**If my guard script crashes or hangs, I assume the skill's command is blocked to be safe?**

By default it runs. On Claude Code's `PreSkillShellCommand` event (v2.1.332 or later), when a `command`, `http`, or `mcp_tool` hook fails, for example by exiting 1 with no JSON output, or times out, the injected command (a shell command run while the skill loads) goes ahead unless the hook's failure blocks the action. Set `onFailure: "block"` for that. On macOS and Linux, in `.claude/settings.json`:

```json
{
  "hooks": {
    "PreSkillShellCommand": [
      {
        "matcher": "Bash|PowerShell",
        "hooks": [
          { "type": "command", "command": "${CLAUDE_PROJECT_DIR}/.claude/hooks/block-rm.sh", "args": [], "onFailure": "block" }
        ]
      }
    ]
  }
}
```

One exception applies: in a Code Mode session where Claude has already run code, a timeout blocks the command by default.